A product director whose company is buying a design studio has two questions for counsel. Does the studio own what it made for its clients, and has it promised to cover those clients' losses if something goes wrong?

Both map to columns in the "M&A Diligence — Standard" schema, found in the tabular-review skill of the corporate-legal plugin in Anthropic's claude-for-legal repository. `ip_ownership` records who owns intellectual property created or used under an agreement, and `indemnification` records who indemnifies whom and for what.

```yaml
- id: indemnification
  label: "Indemnification"
  type: classify
  options: [none, mutual, target_indemnifies, counterparty_indemnifies, ip_only, third_party_claims_only]
  prompt: "Who indemnifies whom, and for what?"

- id: ip_ownership
  label: "IP Ownership"
  type: classify
  options: [each_owns_own, target_owns_work_product, counterparty_owns_work_product, joint, license_only, silent]
  prompt: "Who owns intellectual property created or used under the agreement?"
```

Rows marked `counterparty_owns_work_product` show work that belongs to the client.